**Who is Carta Healthcare, and what do they mean by "hybrid intelligence"?**

Carta Healthcare is a medium-sized healthcare company in North America that uses Anthropic's Claude Platform through AWS. Anthropic's case study on the company traces its start to Stanford Children's Hospital, where slow, manual data collection was holding back meaningful progress. That frustration led to the idea of pairing AI with clinical expertise so that clinical data abstraction, the work of pulling answers for clinical registries out of hospital records, could be done faster, at higher quality and at lower cost. "Hybrid intelligence" is Carta's name for that pairing of AI and clinical expertise.